**The Claude Code CLI is found but won't launch**

Sometimes the Claude Agent SDK locates a file at the path it resolved for the Claude Code CLI and still fails to start it. What your application receives depends on the SDK language. TypeScript code sees its iteration over the messages rejected by an error with no SDK class attached. Python code gets a named exception whose text ends with the error reported by the operating system. That exception is `CLIConnectionError`, and its message has the form `Failed to start Claude Code: <detail>`.